**My setup script runs in a Claude Code cloud session. Can it find out which session it's in, so I can point people back to the conversation later?**

Yes. In cloud sessions, Claude Code automatically sets the environment variable `CLAUDE_CODE_REMOTE_SESSION_ID` to the ID of the current session. You don't assign it yourself; you only read it. Its intended use is the one you describe: take the ID and build a link back to the session transcript.

```bash
echo $CLAUDE_CODE_REMOTE_SESSION_ID
```

If the script also needs to know whether it is in a cloud session at all, check the related variable `CLAUDE_CODE_REMOTE`, which Claude Code sets to `true` in cloud sessions.